For API keys, Claude Platform on AWS is treated as a special case. It uses keys of its own, and a developer creates them in the AWS Console. The ordinary Developer API key is a secret created in the Claude Console, on the page at `platform.claude.com/keys/api-keys`, so the two start in different consoles. How to send the AWS-created key with a request is covered by the API key authentication instructions for Claude Platform on AWS.